**Why an MCP Inspector load test runs slightly past its window**

A 30-second MCP Inspector load test may report an `elapsedMs` such as `30012.4`. The overrun comes from calls still in progress at the cutoff, which are left to complete; it is at most one call long, and the server's `requestTimeout` (set in the catalog or config file) limits each call. When the run lasts its full time, the measurement never covers less than the whole window, which is why `--load-rate 1` over five seconds comes out at 1 call per second. The flag that sets this window is `--load-duration`.

```bash
mcp-inspector --cli <server> --method tools/call --tool-name search \
  --tool-arg query=mcp --load --load-concurrency 20 --load-duration 30
```